MCP Instana Server is a plugin listed in the Claude marketplace. Its listing names the MCP Instana Team as the maker and gives a one-line description: "MCP Instana Server for Observability." The plugin's developer tier is Verified. In the Claude marketplace, that tier marks plugins that come from developers whose identity Anthropic has verified, so the label is a statement about who the developer is.